**My answers are only a paragraph long, so why does the Rust MCP client set the token limit so high? I thought that limit counted only the reply.**

It counts more than the reply. The Rust Model Context Protocol (MCP) client tutorial (docs version 2026-07-28) defines these constants:

```rust
const MODEL_ANTHROPIC: &str = "claude-haiku-5-5";
const MAX_TOKENS: u32 = 10000;
```

The model, `claude-haiku-5-5`, may think before it answers, and the Messages API's `max_tokens` parameter caps that thinking and the reply together. A value sized only for the paragraph you expect to read ignores the thinking's share of the limit. The tutorial sets `MAX_TOKENS` to 10000 to leave room for both, and any value you substitute needs to do the same.